After a food festival ends, its developer writes one teardown loop that sends `DELETE` to every resource the event's agent left behind. The loop rests on the idea that each resource type has a delete route.

On Claude Models on Google Cloud (Anthropic managed), the options differ by type. A memory store has two:

- Archive it with `POST /v1/memory_stores/{memory_store_id}/archive`, which needs `memoryStores.archive`.
- Delete it with `DELETE /v1/memory_stores/{memory_store_id}`, which needs `memoryStores.delete`.

Deployments and dreams (Dreams is a research preview feature) have no delete permission. They are archived with `POST /v1/deployments/{deployment_id}/archive` (`deployments.archive`) and `POST /v1/dreams/{dream_id}/archive` (`dreams.archive`).

The developer splits the loop by resource type. All four permissions are in `roles/claude.user` and `roles/claude.admin`, and `roles/claude.viewer` has none of them.